**Q: Form vs URL elicitation in MCP: what's the difference?**

The main difference is whether the client sees the data. Elicitation is how a Model Context Protocol (MCP) server asks a user for information, and the 2026-07-28 specification defines two modes.

- **Form mode** (`"form"`) is in-band. The server collects structured data through the MCP client, with optional schema validation, and that data is exposed to the client.
- **URL mode** (`"url"`) is out-of-band. The server directs the user to an external URL, and apart from the URL itself, no data from the interaction is exposed to the client.

Choose form mode for ordinary structured input and URL mode for sensitive interactions that must not pass through the client. URL mode was introduced in the `2025-11-25` specification version, and its design may change in future protocol revisions.